Having picked a design for a new booking screen, a freelance developer wonders whether the generated code will match his client's existing style or drift away from it. In Anthropic's Feature Development Plugin, the building happens in Phase 5 (Implementation) of the seven-phase `/feature-dev` workflow, once he has given explicit approval. Claude is directed to read all the relevant files identified in earlier phases first. It then implements the feature using the architecture chosen in Phase 4 (Architecture Design) and the patterns discovered in Phase 2 (Codebase Exploration). The phase calls for following codebase conventions strictly and writing clean, well-documented code. Todos are updated as work advances, so progress is tracked continuously during the build.